It worked at launch in the morning, but by afternoon a recruiting assistant can no longer read candidate pipelines from its sign-in-protected remote server. The developer pasted in a token once and assumed the API would renew it.

Renewal is the application's job. The MCP connector, a Messages API beta that lets models such as `claude-opus-5-6` call remote Model Context Protocol (MCP) servers, accepts an access token for servers that require OAuth authentication. The token goes in the `authorization_token` parameter of the server definition:

```json
{
  "mcp_servers": [
    {
      "type": "url",
      "url": "https://example-server.modelcontextprotocol.io/sse",
      "name": "authenticated-server",
      "authorization_token": "YOUR_ACCESS_TOKEN_HERE"
    }
  ]
}
```

The developer completes the OAuth flow and obtains the token before calling the API, then refreshes it as needed. The recruiting app should therefore put a current token into that field whenever it builds a request.